**Which wait timeouts for dispatchers and servers?**

*Scripting the shutdown half of a Kubernetes redeploy for self-hosted Claude Managed Agents. Same timeout everywhere?*

No: `2m` for the dispatcher, which manages sandboxes, and `90s` for servers. Begin with each environment, putting its namespace after `-n`:

```bash
kubectl -n cma scale deployment cma-dispatcher --replicas=0
kubectl -n cma wait --for=delete pod -l anthropic.com/role=dispatcher \
  --field-selector=status.phase=Running --timeout=2m
kubectl -n cma delete pod -l anthropic.com/role=sandbox
```

These commands scale the dispatcher to zero, wait for its running pods to go, and delete the sandbox pods. Once every environment is done, stop the servers in `cma-server`, with `$server` holding the server Deployment's name:

```bash
kubectl -n cma-server scale deployment/$server --replicas=0
kubectl -n cma-server wait --for=delete pod -l anthropic.com/role=server --timeout=90s
```